**Timeline exercise: lowering review expiry to 365 days on an EFS bucket**

A team has run its Enterprise Frontier Safeguards (EFS) Amazon S3 bucket for two years on the Terraform defaults: `transcripts_expiry_days` at 28 and `review_expiry_days` at 2555, which is about 7 years. It now wants review files kept for one year and plans this command:

```bash
AWS_REGION=us-east-1 terraform apply -var "bucket_name=<bucket name>" \
  -var "organization_id=<organization id>" -var "region=us-east-1" \
  -var "review_expiry_days=365"
```

*Is the change allowed?* Yes. `review_expiry_days` may differ between applies, within 1 to 9999. The region and the other values must repeat exactly, with `transcripts_expiry_days` moving only if Anthropic names another number (a whole number from 1 to 28). A different `organization_id` or `user_profile_id` stops the apply, since both feed the 20 characters in the role names, and forcing it would replace the roles and lock Anthropic out once "Test setup" has passed. Hand edits to the bucket configuration, policies or roles are ruled out.

*What happens to a case written 500 days ago?* The new number covers files already stored, so that case is past the limit and can expire, and earlier versions can be removed too.

*A case written today?* It expires 365 days after being written or replaced, then remains a noncurrent version for another 365 days. Notices, responses and any other object whose name starts with `review-` behave the same way. Deleting all versions removes a file at once.

*A summary?* The shorter value wins, so it expires after 28 days and stays noncurrent for at most 3.

*A transcript?* Nothing changes: 28 days, then 3 as a noncurrent version.

*How low could the team go?* Expiry ignores whether a review is finished, so the value should be at least 8 days above the time allowed to respond to a case. Anthropic can supply that time.